# Troubleshooting: automatic sync for a GitHub-synced Claude plugin marketplace

This entry covers organization plugin marketplaces on Claude Team and Enterprise plans that sync from GitHub. Automatic sync is the "Sync automatically" option, which updates the marketplace after changes reach the repository's default branch.

**Symptom: changing the setting shows "Cannot access repository. Ensure the repository exists and the Claude GitHub App is installed."**
The message can appear even when the App is installed correctly and manual updates succeed. Turning automatic sync on or off requires admin-level access to the repository on GitHub, and Claude checks that through the personal GitHub connection of the person making the change. That connection is separate from the Claude GitHub App installation. Someone with admin access to the repository has to change the setting.

**Symptom: GitHub displays "Claude is requesting updated permissions."**
Automatic sync also needs the Claude GitHub App's Webhooks (Read & Write) permission approved on the installation. Installations created before that permission was introduced show this prompt, and a repository or organization admin must approve it.

**Symptom: a direct push to the default branch did not sync.**
Direct pushes trigger a sync only once the repository's webhook is set up. If the marketplace still offers "Configure webhook," that setup hasn't happened.

**Symptom: a push to a feature branch did not sync.**
This is expected, since changes on branches other than the default never trigger a sync.

**Suspected cause to rule out: no version bump.**
A pull request merged into the default branch triggers automatic sync with or without a plugin version bump, so an unchanged version number is not the reason.

While you sort out any of these, "Re-sync" on the marketplace remains available for a manual sync.